**Our Claude feature is borderline and launch is close. Can we call it non-promptable and confirm with Anthropic afterward?**

The order goes the other way. When you aren't sure whether an offering is promptable (open-ended instructions and open-ended output) or non-promptable (one or both reliably limited), contact your Anthropic account team before you go live. Describe three things:

1. What your customers can enter
2. What they see
3. How you enforce the limit

Until the account team answers, treat the offering as promptable. If you offer Enterprise Frontier Safeguards (EFS), that means each customer has to be eligible when you first serve them with EFS.